**My team wants to try Claude Managed Agents, and I remember it being something you could only get straight from Anthropic. Do we have to leave our cloud provider for it?**

That depends on which platform you use, because Claude Managed Agents is not limited to direct access. Managed Agents, which runs agent sessions in managed cloud sandboxes, is available through four routes:

- the first-party Claude API
- Amazon Bedrock
- Claude Platform on AWS
- Claude Models on Google Cloud (Anthropic managed)

Both AWS platforms are on that list. For Google Cloud, the listed offering is the Anthropic managed one; the Google managed offering and Microsoft Foundry are not among the four. The Agents, Sessions, and Environments APIs behind Managed Agents are in beta.